# Example postmortem: a scheduled run that waited for an answer (Claude Managed Agents, PHP)

This illustrative postmortem concerns a weekly dependency-review job written with the PHP SDK (1.0.0 or later) on Claude Managed Agents.

**Summary.** A cron task started a session on Sunday night. On Monday the review was unfinished, because a tool call had paused for approval and the application had no code to answer it.

**How the session was started.** The job used the four named arguments of the quickstart call and logged the returned ID:

```php
$session = $client->beta->sessions->create(
    agent: ['type' => 'agent', 'id' => $agent->id, 'version' => $agent->version],
    environmentID: $environment->id,
    asyncTools: ['type' => 'enabled'],
    title: 'Weekly dependency review',
);
echo "Session ID: {$session->id}\n";
```

**Investigation.** The engineer on call built the trace link from the logged ID. Its form is `https://platform.claude.com/workspaces/<workspace>/agents/sessions/<session ID>`. The team's API key belongs to a workspace other than Default, so the workspace ID filled the `<workspace>` slot; a key in the Default workspace uses the word `default` there.

**Cause.** The agent's toolset set `permissionPolicy: BetaManagedAgentsAutoPolicy::with()`, the no-argument constructor for the `auto` policy. Under `auto`, a call can pause until the loop streaming the session's events answers it. The job's loop printed messages and ignored pauses.

**Rejected fix.** One proposal was to send `allow` for each pause so that the job would always finish. Code must never approve every paused call, so the proposal was dropped.

**Adopted fix.** The loop now detects a pause, which appears as an `agent.tool_use` or `agent.mcp_tool_use` event with `$event->evaluatedPermission === 'ask'`. Nobody watches the Sunday run, so each such call is answered `deny`.